A `Stop` hook with `type: "prompt"` in Claude Code can ask a Claude model whether all requested tasks are complete. If some aren't, the model returns `"ok": false` with a `reason`; Claude receives that `reason` and keeps working. The handler group has no `matcher`, as `Stop` doesn't support one. A response that also sets `"impossible": true` lets the stop through.

```json
{
  "hooks": {
    "Stop": [
      {
        "hooks": [
          {
            "type": "prompt",
            "prompt": "Check if all tasks are complete. If not, respond with {\"ok\": false, \"reason\": \"what remains to be done\"}."
          }
        ]
      }
    ]
  }
}
```